**Why a client keeps its own history even when the server holds one**

A local copy of the conversation lets an application start over whenever the server-held version can't be continued. With message threads, a best-effort beta of the Claude Messages API (`message-threads-2026-08-12`), that copy goes into a fresh create request, a step called replay. Three errors lead to it. The thread is gone or can't be continued: 404 `thread_not_found`. A newer response exists but its `id` was never received: 400 `thread_already_continued`. Another request is still running and you prefer not to wait: 400 `thread_continue_in_flight`.